**Doesn't `/low-stock` in Windsor.ai for E-commerce also flag my disapproved Google Shopping products? I thought it was a general problem report.**

It doesn't; those are two separate commands in the Windsor.ai for E-commerce plugin for Claude. `/low-stock` lists products that are running low on stock and shows the days of stock left at the current sales rate. Disapprovals belong to `/merchant-center-issues`, which lists Google Merchant Center products with errors or disapprovals. That command groups the products by issue and gives the fix for each. Use the first for inventory questions and the second for trouble with Merchant Center products.